To see which tables a BigQuery dataset holds, or to add a new one, a client calls the collection path `/projects/{p}/datasets/{d}/tables` (project `{p}`, dataset `{d}`): `GET` returns lightweight summaries paged with `maxResults` and `pageToken`, and `POST` creates. Work on one existing table goes to `/tables/{t}` beneath it. Reading its full metadata uses `GET`, changing part of it uses `PATCH`, replacing it entirely uses `PUT`, and removing it uses `DELETE`. These six operations are the Tables endpoints in the REST reference of the bigquery-api skill, part of the bigquery plugin in anthropics/claude-tag-plugins.